`gcloud auth application-default login` and `gcloud auth print-access-token` serve different callers of Claude Models on Google Cloud (Google managed). The first may be needed to set up Application Default Credentials, which the Anthropic SDK client uses. The second prints a token for cURL requests, and because it relies on the gcloud CLI's own login, `gcloud auth login` or `gcloud init` has to run before it.

```bash
# SDK
gcloud auth application-default login

# cURL
gcloud auth login
gcloud auth print-access-token
```